**Our field devices have flaky networks. Which exception means "network trouble" rather than a reply from Claude, and does it include a stream cutting out?**

The answer depends on the Claude API SDK:

- **Java:** `AnthropicIoException` covers a connection failure, a client timeout, and a connection that drops in mid-stream.
- **Ruby:** `APIConnectionError` covers those same three cases. To isolate a client timeout, meaning the SDK stopped waiting, rescue `APITimeoutError` before it.
- **PHP:** `APIConnectionException` covers only a failure before a response arrives or a client timeout.

So a stream cutting out is included in Java and Ruby and excluded in PHP. There, a drop in mid-stream raises the HTTP client's own exception or none, so also confirm that a `message_stop` event arrived.